**The committee now wants slides instead of the memo Claude wrote. Do I have to rebuild it all in PowerPoint myself?**

No. Claude can convert the written investment memo into a PowerPoint presentation. It restructures the content into slides and creates charts that illustrate the key findings. Continue the same conversation and describe the deck you want, for example:

> Convert this analysis into a 6-slide PowerPoint: title slide with recommendation, business model overview, competitive comparison with charts, financial performance trends, valuation summary, and investment thesis.

You can add a line asking Claude to visualize trends with graphs and charts. Drafting the memo from financial data connectors uses capabilities available to Claude Enterprise customers, and those connectors may require subscriptions or licenses with the data providers.